Two Claude models appear in the design notes for a greenhouse planner: one writes the weekly planting schedule, and the other is there to be consulted. The Go developer isn't sure where each model name belongs in a request, or whether the roles can be swapped.

This arrangement is the advisor tool (beta) on the Claude API, and it gives each role a fixed place. The executor is the request's top-level model, set in the `Model` field of `anthropic.BetaMessageNewParams`. The advisor is named on the tool itself, in the `Model` field of `anthropic.BetaAdvisorTool20260301Param`.

The roles are constrained: the advisor must be >= the executor. If the greenhouse planner names a pair that breaks this rule, the API answers with a 400. One pairing that follows the rule is `claude-sonnet-5-6` as executor with `claude-opus-5-6` as advisor.